**`tool_use` and `tool_result` in a memory exchange**

A `tool_use` block is how Claude 4 and later models request an operation from the Claude API memory tool, and it comes at the end of the reply:

```json
{
  "type": "tool_use",
  "id": "toolu_01C4D5E6F7G8H9I0J1K2L3M4",
  "name": "memory",
  "input": {"command": "view", "path": "/memories"}
}
```

Your application runs the operation against its own storage, places the outcome in a `tool_result` block, and sends the conversation back so that Claude can continue. This cycle is the standard tool-use loop, and memory adds no separate protocol to it.